**Decision Guide: Which Legal Builder Hub Setting to Change**

Legal Builder Hub, a plugin in Anthropic's claude-for-legal GitHub repository, recommends and installs community legal skills. Several common situations each point to a particular setting.

**Recommendations feel off target.** Look at the practice profile, `~/.claude/plugins/config/claude-for-legal/legal-builder-hub/CLAUDE.md`. The profile isn't static. Whenever `/legal-builder-hub:registry-browser` or `/legal-builder-hub:related-skills-surfacer` runs, the hub reads it again, which is why changes to practice type, industry or watched registries (the skill sources the hub follows) make later recommendations sharper.

**Your work has shifted.** Either edit the profile file by hand or run the setup interview again with `/legal-builder-hub:cold-start-interview --redo`.

**You are deploying across a firm or enterprise.** The relevant file is `allowlist.yaml`, which declares the sources that community skills may use. The README's advice is to set `mode: restrictive` and to populate three lists: `registries`, `publishers` and `connectors`. Under that mode, if a source is unlisted, the installer will not fetch from it, analyze its skills or install them. The default mode, permissive, warns on anything off the list.

**You are deciding about updates for an installed skill.** The README's notes state that auto-update starts switched off. It can be turned on skill by skill, on the condition that you trust the source. The same README says of the auto-updater that it pins to commit SHAs, requires explicit approval for each update and has no auto-apply mode.